`limit` and `page` are the two query parameters that control pagination on most list endpoints of Claude Managed Agents, a beta part of the Claude API. `limit` caps the number of items returned per page. `page` carries an opaque cursor, a token that the API issued in an earlier response and that the client sends back unchanged. It accepts either a `next_page` value or a `prev_page` value. The list response returns `next_page`, which becomes the `page` value of the following request.